Having built several custom tools for a price comparison service, a developer now wants Claude to visit retailer sites. Out of habit she starts drafting a tool entry with a `name` of her own, and she goes looking for a beta header to attach.

Neither is part of declaring the Claude API's browser use tool, which lets Claude drive a browser that her application runs. The declaration is a single entry in `tools`, with no `name` field and no beta header:

```json
{"type": "browser_toolset_20260801"}
```

That one entry is a toolset, a bundle of member tools such as `navigate`, `read_page` and `screenshot`, and Claude calls those members by their own names. It runs on Claude Opus 4.8 and later, Sonnet 5 and later, Haiku 5.5, and Fable and Mythos models. It isn't available in Managed Agents.